**How to assemble a §512(c) notice with the ip-legal takedown skill**

The takedown skill in the ip-legal plugin (anthropics/claude-for-legal) drafts DMCA takedown notices for attorney review. Its drafting step follows a fixed layout.

1. Open with the sender's address block and the date.
2. Address the notice to the service provider's designated DMCA agent. The agent can be found in the Copyright Office's DMCA Designated Agent Directory at `https://www.copyright.gov/dmca-directory/`.
3. Add the subject line "Re: Notice of Copyright Infringement pursuant to 17 U.S.C. §512(c)".
4. Set out the six elements of §512(c)(3)(A), numbered or clearly set apart. Every one must be present:
   - a physical or electronic signature of the rights holder or authorized agent;
   - the copyrighted work, by title, description and registration number if there is one;
   - the infringing material, with location information;
   - contact information: address, phone and email;
   - a good-faith belief statement, which the skill words as "I have a good faith belief that use of the copyrighted material described above is not authorized by the copyright owner, its agent, or the law.";
   - an accuracy and authority statement made under penalty of perjury.
5. End with a signature line.

Submission is a separate job and belongs to the user. Most service providers publish a preferred form or web intake, and the skill's examples are YouTube's Content ID / Copyright webform, the Twitter/X copyright report and GitHub's DMCA repo. The skill produces only the content of the notice. Claude is told to note in its output which intake path the named provider expects, and the user submits through that path.